Anthropic's joint system card for Claude Fable 5 and Claude Mythos 5 has two subjects. Safety evaluations are one of them. The other is deployment decisions: the card records the decisions made about deploying the two models. Claude Mythos 5, released June 9, 2026, is available only to organizations verified through Anthropic's verification programs, such as the Cyber Verification Program. The card can be read at https://www.anthropic.com/claude-fable-5-mythos-5-system-card.